What a change alters tells a developer where a new Claude Platform speed-up belongs. If it shortens the wait, or the visible part of it, without changing what the model can do, it is a request and display setting, like caching or streaming. If it alters what the model sees or writes, it is a loop and output change. If it gives up dollars, capability or answers for seconds, it is a tradeoff. This three-way classification applies to newly discovered latency levers, which get the same eval as familiar ones.